Overnight, a stock-photo library generates captions for thousands of uploads in one bulk job. The engineer marks each photographer's items so that the photographer's Claude organization pays, and by morning those items have come back as errors while the rest ran.

The job uses Message Batches, which can't bill a customer through Linked billing, the beta Claude Platform OAuth feature that charges a customer's own Claude organization. A batch request marked for the customer gets an `errored` result with an `invalid_request_error`, and nobody is billed for it. Claude Managed Agents can't bill a customer either, so moving the job there wouldn't help.

The fix is to send batch requests with `bill_to` set to `self`, or with no `billing_policy`, so that the library pays. A developer who wants Linked billing on another endpoint can ask for it by contacting Anthropic support.